**Claude Code checkpoints, git and resumed conversations**

Checkpoints, the snapshots Claude Code takes of the files Claude edits, are separate from git. They also remain available when you resume a conversation. Resuming means reopening a session under the same session ID, with either of these commands:

```bash
claude --continue
claude --resume
```

After resuming, the conversation's checkpoints are still there for undoing file changes.